For two weeks, a developer at a furniture workshop has waited for the bookkeeper to approve a company card for one more vendor account. Meanwhile, his prototype, an agent that turns customer sketches and notes into cutting lists, sits untested.

The workshop already pays for a Claude Team plan, so the card isn't needed. Claude Max, Ultra, and Team plans include monthly credits for the Claude API, and using them requires no payment method on Claude Platform. The credits can be used to build and run one's own applications and agents.

The step that starts them is a link between the plan and a Claude Console organization. A Primary Owner or Owner of the Team plan, who also has the Admin or Billing role in that organization, makes the link on claude.ai under **Organization settings > Billing**. Credits then arrive there each billing cycle, or monthly on annual plans.